Reading Claude Python SDK code, you may notice a client built with empty parentheses and wonder where its credential comes from:

```python
client = Anthropic()
```

The SDK gets the Developer API key from the environment, so the source file doesn't have to mention it. The CLI reads its key from the same place. The variable that needs to be set is `ANTHROPIC_API_KEY`.